The `migrate` container runs once when the Docker Compose stack of self-hosted Claude Managed Agents starts, and its job is to create the database tables. The server depends on it: `migrate` has to exit with status `0` before the server starts. That makes its log the place to look whenever the server fails to come up:

```bash
docker compose logs migrate
```